It is Wen's second day at a new job. She has cloned a repository with dozens of folders, her mentor is in meetings, and she has been opening files at random to work out how things fit together.

Claude Code can give her the map. The Claude Code prompt library, a set of copy-paste example prompts, offers this one for getting oriented in a new repository:

```text
give me an overview of this codebase: architecture, key directories, and how the pieces connect
```

Later she gets her first bug, a complaint about uploads being rejected, and needs one location instead of the whole picture. The library's prompt for finding where something happens is a plain question:

```text
where do we validate uploaded file types?
```

For other bugs, Wen replaces the subject of that question with whatever behavior she is looking for.